The maintainer of a public-transit timetable app is listing what could break a small verification script a year from now. Near the top: Anthropic might start signing its access-event history with a different key, leaving the script's saved statements unverifiable.

Claude Platform's transparency log, in beta under Access Transparency for eligible customers, is built to avoid that in a planned rotation. The public keys that sign checkpoints (the signed statements of the log's origin, size and root hash) are served in-band by the verifier keys endpoint of the Compliance API. In a planned key rotation the new key joins that list before it starts signing, and earlier keys stay listed. Checkpoints the maintainer already saved keep verifying.

The script should therefore work from the list of keys, and confirm that a signing key appears in Anthropic's published key fingerprints.